`retry-after`, `x-ratelimit-reset-requests` and `x-ratelimit-reset-tokens` all have the status "fully supported" in the OpenAI SDK compatibility layer of the Claude API. That layer is what answers when an official OpenAI SDK has its base URL set to `https://api.anthropic.com/v1/`. The two reset headers cover the request and token rate limits respectively, and `retry-after` is the retry header. An application that reads any of the three directly can keep the same header names when it calls Claude.